**Q: One of our users closed her account, and I'm writing the cleanup job. She had her own Claude Managed Agents vault with her Slack credential in it. Can I archive a vault from Java, and do I need to build a params object for it?**

Yes, you can archive it, and no builder is needed. A vault is the Managed Agents object that holds credentials for MCP servers, and the Anthropic Java SDK archives one with a single call in the beta namespace. Pass the vault's ID, the value with the `vlt_` prefix returned when the vault was created.

```java
client.beta().vaults().archive(vault.id());
```

Note that this `archive` method sits on `vaults()` itself, so the argument is a vault ID. If your job only stored that ID as a string, pass the string directly.